Tools from every connected Model Context Protocol (MCP) server are exposed to the model by the AI application. A tool is a function that the model calls and a server runs. As a consequence, a prompt supplied by one server can lead the model to call a tool that belongs to another. In a travel planner connected to three servers, a prompt from the Travel Server can result in a call to `checkWeather` on the Weather Server.